**Q: Our game sells in-game currency, bundles and keys, with different prices per region. Which part of the Xsolla AI Toolkit handles that?**

That is the job of catalog-design, one of the eight skills in the Xsolla AI Toolkit plugin in the Claude marketplace. The skill configures the Xsolla catalog for a game and wires the full sell-side flow. Its listed coverage includes virtual items, virtual currency and its packages, bundles, game key packages, item groups and regional pricing. In your case, the in-game currency falls under virtual currency and its packages, the keys under game key packages, and the per-region prices under regional pricing.